A backend engineer maintains the service that his company uses to approve prompts before Claude handles them. His logs show far fewer calls than he expected, and he has been guessing how quickly his code must reply.

Both numbers are in the Compliance API's effective organization settings, returned by GET `/v1/compliance/organizations/{organization_id}/settings`. The `inference_hooks_configuration` setting describes Inference hooks, which ask the organization's endpoint for a verdict on prompts. In its `value`, `prompt_verdict_timeout_ms` is the longest wait for a verdict on a prompt, in milliseconds. `rollout_percentage` is the percentage of requests that are inspected, from 0 to 100.

A `rollout_percentage` of 10 would explain the quiet logs, and a `prompt_verdict_timeout_ms` of 2000 would give his service at most two seconds. The setting appears only while `inference_hooks_enabled` is true and an endpoint has been saved; when it is absent, no prompt is inspected.